**Q: I've run design teams for years, so I'm curious about the process. Once Claude has a design plan under the frontend-design skill, it goes straight to writing code, doesn't it?**

There is a review step first. In the second pass of its two-pass process, the frontend-design skill in anthropics/claude-plugins-official has Claude check the plan against the brief before building. The test is to work through a similar prompt and see whether it arrives somewhere similar. Any part that reads like the generic default for any similar page, and not a choice made for this specific brief, gets revised, and Claude is to say what it changed and why. Coding begins only after the plan's relative uniqueness is confirmed, and it follows the revised plan.